A sales coordinator sees one draft quote with a warning beside the labor figure and another with a line that was not priced at all. She wants to know what separates them.

In the Claude for Manufacturing plugin, every commercial rate is in exactly one of four states, recorded in the `### Commercial rates` section:

```markdown
- **Labor rate:** set in environment (MFG_LABOR_RATE)
- **Labor rate:** confirmed 71.00/hr - given by Pat Doyle, 2026-10-02
- **Labor rate:** placeholder 62.00/hr - assumed from the FY25 budget, not confirmed
- **Labor rate:** not set - see gaps
```

A rate set in the environment is recorded by variable name only, never by value. A confirmed rate shows who gave it and the date. The first three states price the job, and a placeholder carries the label "placeholder rate — not confirmed". A rate that is not set blocks the line it feeds.